Marco runs a small web agency and uses Claude Code from the desktop app. He had a scheduled task that went through without him because he once approved a command with the button that remembers the choice. After an update, that button's options looked different, and the task sometimes sat waiting for him.

Claude Code 2.1.325 changed how "Always allow" works in Desktop, IDE and SDK hosts. A rule on its own is now offered only when saving that rule would actually allow the same command the next time. Where it would not, the rule alone is no longer on offer. The changelog notes the consequence: a scheduled task that relied on such a rule can now stop and wait for the user's answer.